**We publish a connector for Claude. During setup inside the app, users see a help link. Can we point it at our own support site?**

You can't. The help-docs link that Claude shows in its in-product connector setup flow is not customizable by partners. A partner here means an organization that lists its MCP server as a connector in the Connectors Directory, the catalog that serves claude.ai, Claude Desktop, Claude Mobile, Claude Code, and Cowork. Having a listing doesn't give you control over that link, so plan your onboarding material without relying on changing where it leads.